The **OpenSSH Client** optional feature in Windows is one way to give Claude Desktop the SSH client it needs. Add it and install pending Windows updates when `ssh -V` in PowerShell doesn't show `OpenSSH_for_Windows_` with 9.4 or later. The alternative is to install Microsoft's newer OpenSSH build. Either way, quit Desktop and reopen it afterward. If the same `ProxyJump`, Kerberos or host key message returns and someone else manages the Windows computer, send that person Desktop's logs.